**Version ID or timestamp when deleting a skill version**

A value like "1759178010641129" is a Unix epoch timestamp, and it is how a skill version is addressed when a Claude API delete request carries the `skills-2025-10-02` beta header. Without that beta header, the request names the version by its version ID. Whichever form applies goes in the `version` path parameter of Delete Skill Version, the beta-reference endpoint `DELETE /v1/skills/{skill_id}/versions/{version}`.